**Decision guide: when to use the document-critique template**

The playground plugin in Anthropic's claude-plugins-official GitHub repository builds playgrounds, which are self-contained interactive HTML files that end in a prompt to copy back into Claude. Among its templates is `plugins/playground/skills/playground/templates/document-critique.md`. Choose it when the material is text and the job is structured feedback in which someone approves, rejects or comments on each point.

The template names five example use cases, each with its own focus:

- **A SKILL.md file.** The review looks at the quality of the skill definition, its completeness and its clarity.
- **A README.** The critique covers documentation quality, missing sections and unclear explanations.
- **A spec.** Attention goes to the clarity of requirements, missing edge cases and ambiguity.
- **A proposal.** Feedback addresses structure, argumentation and missing context.
- **Code comments.** The review weighs docstring quality and how useful inline comments are.

These are examples, and the template also applies to any text that needs the same approve/reject/comment workflow.

Once the template is chosen for a specific document, the preparation follows a fixed order. The document is read first. Suggestions are then generated from an analysis of it, each with a specific line reference, clear and actionable wording, and a category tag. Finally, the document content and the suggestions array are both embedded in the HTML.

The category tag comes from a set of five: clarity, completeness, performance, accessibility or ux. The template's own sample suggestion, "The description is too long. Consider shortening.", refers to "Line 3" and is tagged clarity.